**Get Activity Summaries (Claude API, organization Analytics)**

Get Activity Summaries is one of the organization Analytics endpoints in the Claude API. It returns activity summaries for the organization as a whole and covers a date range rather than one given day. The endpoint is called with the GET method:

```http
GET /v1/organizations/analytics/summaries
```

Each per-day entry in the response is an `AnalyticsSingleDayActivitySummary` object.